# Code review: a Notion credential for a Claude Managed Agents vault

The submitted payload creates an `environment_variable` vault credential, whose secret replaces an opaque sandbox placeholder at egress. The agent runs in a `cloud` environment with `limited` networking; a self-hosted sandbox would not support this credential type.

```json
{
  "display_name": "Notion API key for sandbox",
  "auth": {
    "type": "environment_variable",
    "secret_name": "NOTION_API_KEY",
    "secret_value": "ntn_your-secret-here",
    "networking": { "type": "unrestricted" },
    "injection_location": { "header": true, "body": null }
  }
}
```

**Blocking: `"body": null`.** An explicit `null` on either field, or on the object, returns 400. Drop the field or write `false`. Keep `header` on, as disabling both locations is also a 400. The response will report both resolved values, which confirms the result.

**Strongly recommended: limit the hosts.** `unrestricted` exists for cases where the domains cannot be enumerated in advance. This agent only calls Notion, so a limited list ensures the key is never sent to an unauthorized host.

**Note: header-only does not make up for open hosts.** The two settings are independent. `injection_location` picks the request parts that get the secret, for every host the credential covers, and only `allowed_hosts` picks the hosts.

**Follow-up: the environment.** Listing a host on the credential determines where the secret is used and does not open network access. Add `api.notion.com` to the environment's `allowed_hosts` too, or the request fails.

Revised payload:

```json
{
  "display_name": "Notion API key for sandbox",
  "auth": {
    "type": "environment_variable",
    "secret_name": "NOTION_API_KEY",
    "secret_value": "ntn_your-secret-here",
    "networking": {
      "type": "limited",
      "allowed_hosts": ["api.notion.com"]
    },
    "injection_location": { "header": true, "body": false }
  }
}
```